**Letting gateway pods reach the database on Amazon EKS**

Pods can connect to the private Amazon RDS for PostgreSQL endpoint only when two network conditions hold in the Claude apps gateway AWS example. First, the EKS cluster sits on the example's VPC, `$VPC_ID`. Second, `claude-gateway-db` admits the pod or node security group of the cluster instead of `$GW_SG`, which belongs to the ECS tasks. The cluster has to exist beforehand, with an IAM OIDC provider and the AWS Load Balancer Controller in place, and the operator's machine needs `eksctl` and `kubectl`. Together these are the requirements of the example's EKS track, a sample for customer-managed infrastructure.